Between client appointments, a salon owner named Keisha glances at several proposed changes to her ads and types, "just do all of it." She is short on time, but she still needs to know what she is agreeing to spend.

For exactly this reply, the ad-manager skill in Anthropic's Small Business plugin gives Claude an instruction: restate the total dollar impact in one line and get a yes on that number specifically. The skill's example, with sample figures, reads:

```
that's USD 860 saved and USD 460 added, net saving USD 400 a month, four changes. Confirm?
```

That line carries the amount saved, the amount added, the net per month and the count of changes. The skill normally wants a separate yes for each change, since approving a plan is not approving each money decision. The one-line total ties Keisha's blanket approval to a dollar figure she has seen.